**Review comments: fleet configuration against Claude Code 2.1.345**

A teammate summarized the organization's Claude Code setup as follows, and the reviewer checked it against the changes reported for 2.1.345 (December 10, 2026).

```
1. macOS profile:   cleanupPeriodDays placed under Settings
2. Bedrock:         ANTHROPIC_DEFAULT_OPUS_MODEL pinned, to hide older models
3. Runner wrapper:  --system-prompt, meant to replace the server's prompt
4. Background hook: in the host's settings.json and in the project
5. Runner git:      GIT_SSL_NO_VERIFY set, proxy inspects TLS
6. Windows cleanup: claude purge, exit status not checked
```

**Line 1.** In macOS managed preferences profiles, `cleanupPeriodDays` and `desktopSessionCleanupPeriodDays` under `Settings` were ignored again, as before 2.1.341. Move the key outside `Settings`.

**Line 2.** The pin won't hide them. On Bedrock and Vertex, `/model` began listing versions older than the pinned one as well. Use `modelPicker` to set our own list.

**Line 3.** A breaking change in 2.1.283 made a self-hosted runner wrapper's `--system-prompt` or `--append-system-prompt` text add to the server's prompt. Replacing the prompt takes the flag's `-file` form.

**Line 4.** The runner was changed to run the host's background hooks even when a project lists the same hook, so this one can run twice. Keep one entry.

**Line 5.** For Anthropic-managed git, `GIT_SSL_NO_VERIFY` may not be enough since 2.1.283 (breaking). Set `GIT_SSL_CAINFO` to the proxy's CA file.

**Line 6.** On Windows, in a few setups such as `~/.claude` linked to a network share, `claude purge` was changed to leave data in place and exit with status 1. Check the status, and keep the output, which lists what to delete by hand.